**From shared output to desktop app: Claude's "Install as app"**

On November 24, 2026, Anthropic announced "Install as app," a feature for creating, running, and sharing desktop apps from Claude artifacts. It began rolling out that day in beta in Claude for Mac and Windows.

Anthropic explains the feature through a change in how artifacts are used. An artifact started out as a work output that a person would share, such as a chart or a webpage. By Anthropic's account, people now treat artifacts as tools for everyday work: a meeting prep page that regularly pulls from calendar and email, or a tracker for the orders that need to ship that day. The company's view is that a tool someone relies on for work should open like their other apps and remind them when something needs attention.

Installation changes where the artifact lives. As a Mac or Windows app, it has its own icon and opens in its own window instead of inside Claude. It can be shared with other people. Before it can interact with the computer, it needs the user's permission, and the user decides how much to allow.

The app stays tied to Claude in several ways. It can use Claude and the user's connectors, and when the underlying artifact is edited, the app updates automatically. Anthropic says this simplifies building and maintaining apps for knowledge workers and developers alike. Any requests that the app sends to Claude count toward the usage limits of the user's plan.

Installed apps are able to send notifications or add items to the menu bar or system tray. Permissions are chosen app by app, and on Team and Enterprise, admins can turn app permissions and full access on or off for their organization.